Reorganizing Terraform code for Anthropic resources doesn't have to archive anything. With the Anthropic Terraform provider, three goals map to three constructs. If a resource needs a new address, write a `moved` block. If you want Terraform to stop managing a resource without archiving it, write a `removed` block with `lifecycle { destroy = false }`. To guard a resource that must never be archived by a faulty plan, add this to it:

```hcl
lifecycle {
  prevent_destroy = true
}
```